# Troubleshooting Claude Tag connectors: setup links and Assign access

These entries are for admins (the **Owner** role or the **Claude Tag Admin** permission) working under **Organization settings > Claude Tag** > **Claude's access**. A setup link lets a teammate submit a service's credential directly. **Assign access**, on a connector's page, lists where Claude can use the connector.

**The Copy setup link for another admin button is unavailable.**
Either the credential type isn't Bearer or Basic, or the credential has path prefixes, which a setup link can't carry. For a Bearer or Basic credential, send the link without prefixes, approve the submitted credential, and restrict it by path afterward.

**I can't find a link I sent.**
Its location depends on whether the service has a connector. With a connector page, look in **Access from** for a row reading **Setup link waiting for a teammate**. Without one, look on the **Claude's connectors** tab under **Setup links waiting for a teammate**.

**The link's ⋮ menu has no Copy link for another admin.**
That item is offered only until the link expires. On a connector page, a lapsed link's row reads **Setup link expired**. **Revoke link** is in the same menu.

**Assign access won't add or remove a credential that a bundle holds.**
A bundle groups access that is applied to places together. When it holds the credential along with other access, such as other connectors, **Assign access** can neither add that credential to a place nor take it off one.

**"This credential was added for one place only".**
The credential stays where it is. To use the service in another workspace or channel, connect the service again from that place's page.